**Lowering the risk in a doubtful research assumption**

A scientist whose project rests on an assumption that is unlikely to hold can respond in several ways. The test of that assumption can be run sooner, several candidates can be tried in parallel, the question can be reframed, the work can move to another biological system, or a complementary approach can run alongside the main one. These five responses to assumptions scored 4 or 5 on a 1-5 risk scale come from Risk Assessment and Assumption Analysis, the second skill within scientific-problem-selection in Anthropic's Bio-Research plugin.